**`provider` on a `federated_actor` in Get Cost By Dimension**

`provider` identifies the trusted provider that asserted the caller's identity for a `federated_actor`, the federated (cloud-platform) identity type in the Claude API's beta endpoint `GET /v1/organizations/analytics/cost`. Its `type` determines the other fields:

- `aws`: `account_id` and `signed_principal`, the AWS-signed ARN of the IAM principal that made the requests
- `azure`: `subscription_id`
- `gcp`: `project_number`
- `oidc`: `issuer`, the federation issuer's URL, which can be null